**Sign-up in progress**, "Signed in as a different account" and "Not found" are three messages from Claude Platform on AWS account setup. The first is a static banner with no progress bar, shown for the few minutes that AWS spends provisioning the account. The second can follow the setup link; **Log out and continue** reauthenticates you with the email address you entered. The third might appear briefly during the sign-in redirect and can be dismissed.